The sandboxed shell in Claude Desktop on 3P is the isolated environment where commands that the agent runs in a task execute, such as `curl`, `pip`, `npm` and `git`. Its proxy behavior depends on the platform. On Linux, those commands connect directly. On macOS and Windows, they follow a PAC (proxy auto-configuration) script only while the sandbox has its copy of that script. The `allowedEgressHosts` setting still applies inside the sandbox on every platform, and it sits in front of any proxy.